**Why `~` and `$HOME` don't expand in Claude Code settings**

Shorthand like `~` or `$HOME` stays exactly as typed when it appears in a value under the `env` key of a Claude Code `settings.json` file. Expanding such shorthand is a shell's job, and these values go into Claude Code's environment with no shell in between. Spell out the full location for any variable that expects a path. For `CLAUDE_CONFIG_DIR`, which project and local settings aren't allowed to set, the entry looks like this: `"CLAUDE_CONFIG_DIR": "/home/you/.claude-work"`.